Six social rows and two email rows should yield exactly six Canva designs, not eight, in the good example given by the gotchas file of Anthropic's canva-creator skill (small-business plugin). Only social rows receive designs, while email rows never reach a Canva endpoint. The example keeps the two kinds apart with a calendar column called Path, which labels each row either "Canva (social)" or "Text-only (no Canva)".